**What happens when you select Create with Claude in the plugins Add menu**

*I can explain exactly what I want a plugin to do, but I have no interest in writing skill files. What does the Create with Claude option actually do when I click it?*

That option is built for your situation: pick it when you can describe the task but would rather not author skill files yourself. Selecting **Create with Claude** from the **Add** menu on the your plugins page starts a new conversation, or a new Cowork task if you're in the Claude desktop app. A request to create a plugin is already filled in, and you send it. From there you tell Claude what the plugin is for, and Claude writes the skills and commands.